An assessment specialist reviews quizzes whose wrong answers nobody picks. The authors wrote each question first and added wrong options afterward.

The `k12-check-for-understanding` skill in Anthropic's k12-teacher-skills repository reverses that order. Before writing any item, Claude is told to build a map from the errors prioritized in `references/learning-commons-kg.md`, asking for each: "what would a student reasoning this way do here, and what must the stem contain to give them the chance?" The stem is the question text.

| Error pattern | Prerequisite gap or on-grade? | Stem feature needed |
|---|---|---|
| [pattern] | [which] | [what must appear in the stem] |

The map is internal working and appears in neither output file. The skill's stated reason is that a distractor invented after the stem was written "comes out merely wrong rather than plausible" and discriminates nothing.